A retailer's warehouse safety Q&A tool calls Claude on Microsoft Foundry. To stop refusals from reaching floor staff, a contractor adds a list of backup models to each request and gets a 400 `invalid_request_error` that seems to be about some other product:

```text
The `fallbacks` parameter is not supported for Azure AI Foundry requests.
```

The request wasn't misrouted. "Azure AI Foundry" in this message is another name for Microsoft Foundry. The `fallbacks` parameter belongs to server-side fallback, the beta feature in which the API itself retries a refused request on another model, and Microsoft Foundry doesn't offer it. Its supported platforms are the Claude API and Claude Models on Google Cloud (Anthropic managed), both in beta.

Staying on Microsoft Foundry, the contractor drops `fallbacks` from the requests and handles refusals either with client-side fallback or with retry code written for the tool.